# Exercise: calling a Claude model that has no Swift constant

**Setting.** An app uses Claude for Foundation Models, the beta Swift package that makes Claude a server-side language model in Apple's Foundation Models framework (OS 27 betas, Xcode 27 beta). The team wants to call a model with the illustrative ID `claude-experimental-x`. It rejects sampling parameters and accepts only low and high effort. The installed package has no constant for it.

**Task.** Build the model value, then answer two questions.

**Solution.** A `ClaudeModel` pairs an ID with capabilities, which state what the model accepts. Compiled-in constants such as `.sonnet5` already hold correct capabilities. Any other ID needs them written out:

```swift
let model = ClaudeModel(
  id: "claude-experimental-x",
  capabilities: .init(samplingParams: false, effortLevels: [.low, .high])
)
ClaudeLanguageModel(name: model, auth: auth)
```

The `auth` value is the app's credential.

**Question 1: why is the ID alone not enough?** The package picks request fields from the declared capabilities, which cover sampling parameters, effort levels, adaptive thinking, structured output and image input. Sending a field that the model rejects is a hard error, so the package deliberately offers no shorthand that guesses.

**Question 2: can one hard request ask this model for more than high effort?** The mechanism exists, but this model doesn't fit it. Apple's named reasoning levels stop at high, and a single request reaches beyond them with a custom reasoning level, `.custom("xhigh")` or `.custom("max")`, which maps directly to the Claude effort of that name. This model accepts neither level. A request that carries no effort gets the model's default level from the Claude API, and that default varies by model.